**Is `"titles"` a new thinking type on the Claude Messages API, something I'd use in place of `"adaptive"`?**

No. It belongs in a different key of the `thinking` object. The `type` stays as it is, and `"titles"` is a value for `display`:

```python
thinking={"type": "adaptive", "display": "titles"}
```

That value switches on thinking titles, brief status lines that stream while Claude thinks and name the thing it is currently working on. Your interface can show them as progress during long reasoning.

The feature is in beta, so every streamed request that uses it has to carry the `thinking-display-titles-2026-12-01` beta. Leave that header off and the Messages API answers `"titles"` with a 400 error.